Slack's own identifiers for a channel under another workspace are what the Anthropic Terraform provider reports for one of the six settings levels, the places a Claude Tag setting's value can come from. They are grouped in a read-only nested attribute called `slack`, with nothing else beside it at that level. The `anthropic_beta_claude_tag_slack_workspaces` data source places this level under `items.sources.environment_id`, `items.sources.guest_policy` and `items.sources.instructions`, and names it `slack_grid_channel`.